**`role_ids`, `rbac_group_id` and `display_name` in the Claude Admin API**

These three fields are the names that Admin API RBAC responses use in Claude API version `2026-10-21`, where the old names are no longer returned.

| New name | Old name | Endpoints |
| --- | --- | --- |
| `role_ids` | `roles` | RBAC groups: create, list, retrieve, update |
| `rbac_group_id` | `group_id` | RBAC group members: list, add, and the response to removing a member |
| `display_name` | `name` | RBAC roles: list, retrieve |

Code that parses these responses has to read the new names.